**I copied the 5,000-token trigger from Anthropic's memory cookbook into my production agent. That's the recommended setting, right?**

It isn't. In the Claude Cookbook memory tutorial (for Claude Sonnet 4.6, dated May 22, 2025), 5,000 was a low threshold chosen for the demo. For production, the tutorial recommended context editing triggers of 30-40k tokens. In the beta `clear_tool_uses_20250919` strategy, which removes old tool results on the Claude API, that looks like this:

```python
"trigger": {"type": "input_tokens", "value": 35000}
```

Size `clear_at_least` according to your tools as well. Memory tool results are small, about 50-150 tokens each, whereas for large tool results such as web search or code execution the tutorial suggested higher values like 3000-5000 tokens.